Every Friday, a deputy general counsel has to tell her boss where the legal side of a closed acquisition stands. Assembling the update from scattered notes takes her hours.

Mode 3, Status Report, of the integration-management skill in Anthropic's claude-for-legal corporate-legal plugin builds it from the current tracker state:

```
/corporate-legal:integration-management --report [--deal [code]]
```

The report's first section is an executive summary, a paragraph of 2-3 sentences on overall status, the biggest risk, and the key win since the last report. Next come Required Consents and contract assignment progress by tier. The workplan section covers items that legal owns, grouped as overdue, due this week, and completed since the last report. The final two sections list blockers and decisions needed, then key dates coming up.